**Is there a name for it when Claude pauses to reason after a tool comes back? I'd like to look it up.**

The term on Claude Platform is interleaved thinking. It covers any thinking that sits between tool calls: a tool returns, and Claude can reason about the result before it either calls the next tool or writes its answer. When it is absent, Claude thinks just once, at the start of its turn.

Interleaved thinking is part of adaptive thinking, and it works on supported models such as Claude Opus 5.6 and Claude Sonnet 5.6. Claude Opus 4.5 and Claude Haiku 4.5 are exceptions, since they interleave only with the deprecated extended thinking and the beta.